**Why would cache be outside a customer-managed key when it comes from the same requests?**

Because coverage depends on how the data is held, not only on where it came from. On Claude Platform, customer-managed encryption keys (CMEK) leave two categories to Anthropic's key: data that isn't at rest, and data whose TTL (time to live) is shorter than 24 hours. Cache is the example that Anthropic gives. Meeting either condition places data under Anthropic's key. Features that store data under Anthropic's key stay available with CMEK; the data simply isn't encrypted with your key. Message content, files, and attachments are listed among the data that your key does encrypt.